Mei runs content for a personal finance newsletter and has prepared a list of explainer prompts. She would like to hand the whole list to Claude in one go and get back a reference for checking on the work later.

One call to the Message Batches API does it, and the requests are processed asynchronously at 50% lower cost. The Claude Cookbook's batch processing tutorial (October 8, 2024) submits a batch with the Python SDK's `client.beta.messages.batches.create`, passing the list as `requests`.

```python
import anthropic

client = anthropic.Anthropic()
batch_requests = [
    {
        "custom_id": "question-0",
        "params": {
            "model": "claude-sonnet-5-5",
            "max_tokens": 1024,
            "messages": [{"role": "user", "content": "What's the difference between mutual funds and ETFs?"}],
        },
    }
]

response = client.beta.messages.batches.create(requests=batch_requests)
print(f"Batch ID: {response.id}")
print(f"Status: {response.processing_status}")
print(f"Created at: {response.created_at}")
```

The returned object describes the batch through its `id` (such as `msgbatch_01GgqTz9XzriGNHzTSGZsJJ8`), `processing_status` and `created_at`. The `id` is the reference that Mei keeps for later status checks.